**Q: Reviewing a PR in anthropic-sdk-python, I noticed a parsed object keeps keys its model class never declared. I assume I should report that and ask the author to strip them?**

No, the repository's own review rules in REVIEW.md point the other way. Keys that a parsed model does not declare, which stay on the parsed object, are on the "Don't report" list, so leave that alone.

What reviewers do report, as Important, is code that drops keys a model does not declare from tool input Claude wrote. Here "model" means the data model that the input is parsed into. Asking the author to strip undeclared keys from Claude's tool input would introduce exactly the pattern that REVIEW.md flags.